Changing models is the riskiest cost move for a Claude app when no eval exists, so the no-eval checklist saves it for the final position, after caching, input trim, agent-loop hygiene, output, batch and effort. An eval changes the calculation. With quality measurable, a team can see when a stronger model running at lower effort costs less, and that discovery is worth pursuing early. The mismatch between the two sequences is intentional, and it explains the early place of the model × effort walk in the eval-driven search.